**Q: We mostly buy companies, but we're divesting a unit this year. If I answer "buy-side" during the corporate-legal plugin's setup interview, I assume it will treat every deal as buy-side from then on?**

No. In the M&A module of the cold-start interview (the setup skill for the corporate-legal plugin in Anthropic's claude-for-legal repository), the buy-side, sell-side or both question sets only the house default. The skill's reasoning is that most companies have experienced both sides over time. The actual side for a live deal is captured by the per-deal `--new-deal` flag.

The same deal posture questions cover two other points. One is whether you are a serial acquirer with a standard playbook or design each deal from scratch. The other is who runs deals on your end: corp dev, legal, outside counsel as lead, or a mix.